# Briefing: how the user's brief shapes a QuickDesign UGC video

The QuickDesign skill in anthropics/claude-plugins-community instructs an agent on making talking-avatar videos, by default with `seedance-2.0-r2v` (Seedance 2.0 reference-to-video). Several departures from the defaults depend on what the user asks for, and some must be shown to the user.

A user may explicitly want Sora 2 audio quality for a cinematic single shot lasting 4, 8 or 12 seconds, and the pipeline then names `sora2-i2v`. The skill describes its native mix as cleaner. It lacks `audio_urls`, the audio reference that holds a voice steady across segments, so voice continuity needs a different strategy.

A budget-tight brief for a simple loop, with no need for voice or product fidelity, points to `kling-2.1-standard`. It costs less, but without `@Image1` reference labels or `audio_urls` it is limited to single segments.

Whenever more than one model is viable, as with a Sora 2 request on a single-shot brief of 12 seconds or less, the agent is told not to pick silently. It uses the `AskUserQuestion` tool, lists `seedance-2.0-r2v` first with the mark `(Recommended)`, and includes `seedance-2.0-i2v` only when the user has named that model.

The look of the cuts gets similar treatment. Podcast, editorial, cinematic or multi-shot storytelling briefs, and requests for "different angles", lead to the angle-cut style, in which nano-banana-2 creates angle-shifted reference images for segments 2..N. Each edit costs about 24 credits at 2K, the default, and about 48 credits at 4K, used when product detail matters. An editorial pose, prop interaction or dramatic lighting in the reference image also makes angle-cut the likely better choice in the skill's view, and the agent then states that choice in the plan summary, where the user can switch.